The **Block** value of the Channel member edits setting in Claude Tag doesn't stop a channel manager from editing channel instructions. Even when the scope has that setting on **Block**, the manager of the Slack channel can still change them. A channel manager is a member of the Claude organization who can set up Claude in specific channels without the Owner role. The role is available on the Enterprise plan and is assigned one channel at a time.